**Q: I'm wary of a tool that simply agrees with whatever hypothesis I feed it. What does Anthropic claim Claude does for research groups?**

In presenting the Claude Team plan for scientists, Anthropic says Claude pushes back when the evidence doesn't support a claim, cites its sources, and shows the math behind its results. On the practical side, Anthropic says Claude generates and tests hypotheses, writes code, and runs analyses on your data. It also says Claude scales compute on demand, from your laptop up to hundreds of GPUs. As for ownership, Anthropic's statement is "Your research data stays yours." These are Anthropic's own descriptions of the plan, and they are not tied to a named Claude model version.